Before adding a per-step status line to an agent on the Claude Messages API, check its model ID. In the Sonnet family, `claude-sonnet-5-6` and `claude-sonnet-5-5` qualify, and in Opus, `claude-opus-5-6` and `claude-opus-5-5`. Mythos has `claude-mythos-5-2` and `claude-mythos-5-1`, while Fable has three: `claude-fable-5-2`, `claude-fable-5-1` and `claude-fable-5`. These nine are the supported models for progress updates, the beta feature that shows the notes Claude writes between tool calls.